**Q: I'm an Owner thinking about disabling Claude project sharing org-wide for a week. Flipping it back on restores everything, I assume?**

Not entirely. Turning off project sharing for the whole organization converts public projects, the ones open to everyone in your organization, into private ones. People whose only access came from a project being public lose that access.

Re-enabling sharing doesn't reverse the conversion: those projects remain private. With sharing and public projects enabled, the creator of a project can make it public again by clicking "Share" and selecting "Everyone at [your organization]" under General access. Users a project was already shared with keep their access throughout. All of this concerns classic projects on Team and Enterprise plans.